**How does Claude Code decide whether a model is "strong enough" to be my advisor?**

Claude Code ranks models by capability for the advisor role. The advisor, a deprecated feature in which Claude consults a second model at key moments, has to rank at or above the session's main model. The main-model order, lowest first, is:

1. Haiku 4.5
2. Sonnet 4.6
3. Opus 4.6
4. Sonnet 5 or Haiku 5.5
5. Opus 4.7 or Opus 4.8
6. Sonnet 5.5
7. Sonnet 5.6
8. Opus 5 or later
9. Fable 5
10. Fable 5.1
11. Fable 5.2

Family names alone don't settle it: Sonnet 5.5 sits above Opus 4.8, and Haiku 5.5 sits above Opus 4.6.